An IT automation script at a logistics company lists the company's Claude Enterprise organizations without trouble. Its next step, fetching the people in each organization, fails with 403 Forbidden, although both calls send the same key.

The cause is the scope on the Compliance Access Key, the credential used for these Compliance API calls. The directory and effective-settings endpoints generally require `read:compliance_org_data`. Three sets of endpoints require `read:compliance_user_data` instead: the user endpoints, the user-preference endpoint (which is in beta) and the group-member endpoints. A key holding only `read:compliance_org_data` can list organizations, but List organization users rejects it with 403 Forbidden.

For a script that enumerates the directory, the developer creates the Compliance Access Key with both `read:compliance_org_data` and `read:compliance_user_data`. One key then covers the organization listing and the user listing.